`MessageTokensCount` is the result type of token counting in the Claude C# SDK. An awaited call to `client.Messages.CountTokens` returns it, and its `InputTokens` property holds the count as a `long`. The call takes a `MessageCountTokensParams` object that names the `Model`, for example `"claude-opus-5-6"`, and lists the `Messages` to be counted.

```csharp
MessageTokensCount result = await client.Messages.CountTokens(new MessageCountTokensParams {
    Model = "claude-opus-5-6",
    Messages = [new UserMessageParam { Content = "Hello" }],
});
long tokens = result.InputTokens;
```